**Could someone guess the sign-in code that a developer types into the Claude apps gateway verification page?**

Guessing it is impractical by design. Claude apps gateway signs Claude Code developers in with the RFC 8628 device grant, in which the developer enters a short code, the `user_code`, on the gateway's `/device` verification page. That code is 8 characters long, and each character comes from a 20-character alphabet. The search space is therefore 20⁸, or about 2.56×10¹⁰ combinations. Each code also expires after 10 minutes, so an attacker has only that window to hit the right value. On top of that, the gateway applies per-IP rate limits on the device-grant endpoints, and the verification page enforces same-origin POST.